"Is it enough to return the paragraph of text that matched?" asks a developer who is wiring a case-law database into the Claude for Legal plugins. Her search tool currently sends back bare excerpts with nothing saying where they came from.

It isn't enough under Anthropic's connector guide, CONNECTORS.md in the anthropics/claude-for-legal repository. The guide asks for provenance in results, meaning information about the origin of each item. Three things should come back: the source, the date retrieved and a citation-ready identifier.

The reason lies in how the plugins work. They tag every citation by source, and the guide says a connector, the MCP server that exposes a data source to Claude, should make that possible. She would extend each search result so the excerpt arrives along with those three pieces of information.